**Q: Here's a situation I keep wondering about. There's an old incident open against a payment provider, and the only thing Claude can check is that checkouts look fine. What does Anthropic's On-Call Kit have it do?**

If the checks can't see the incident's actual symptom, the kit's ONCALL.md policy template tells Claude not to call the incident stale, the state for an open incident that looks abandoned. A healthy proxy covers only the path it measures. The template uses this very case: "checkouts are flowing" proves the checkout path, not the whole payment provider.

When Claude does post a "looks stale" nudge, the policy requires it to carry one line of evidence. The template's sample reads "thread quiet 26h; merges flowing; no related alerts".